**Hearing fewer theme sounds than expected in the Desktop app**

When a mod's theme seems partly muted in the Claude Desktop app's Code tab, look at what the session is doing. Total silence during dictation, a voice call, or a spoken reply is intended, and ending the speech brings the sound back. An unanswered question or permission prompt blocks everything except the `cues.ask` sound, so answer it. An unfocused window lets through just `cues.done`, the end-of-turn sound, and a click in the window restores the rest. These rules govern the `sound` a Claude Code mod passes to `$.theme.set` on v2.1.329 or later.